**Can a prompt be judged by reading it?**

Reading over a customer support prompt reveals little about how it will hold up in conversation, because prompt quality is difficult to gauge until the prompt is running. Anthropic's walkthrough for a Claude support agent therefore has the developer wire the prompt into a modest app, using the Anthropic SDK for requests and Streamlit for the chat screen. Running that app and measuring the results makes up the recommended pair of steps: deployment in a test production setting, plus evaluations.